Ending one user's Sign in with Claude (beta) link through the Claude Console starts with getting an ID, because sign-in connection rows don't name users. Look up the person's `sub` claim under the app's **User events** tab and copy the most recent **Connection ID**. Switch to **Overview**, locate the matching row, open its menu, choose **Unlink**, and confirm. When no ID turns up, the user can remove the link on claude.ai instead.